Volunteers at a community tool library keep adding inventory entries with half the details missing. Lena, who looks after their Claude Code plugin, wants a command that asks for the details first and only then creates the entry.

The `mcp-integration` skill in the plugin-dev plugin (anthropics/claude-plugins-official) calls this the Simple Tool Wrapper pattern. A command file pre-allows one MCP (Model Context Protocol) tool in its frontmatter through `allowed-tools`. Its steps then gather details from the user, call that tool and confirm the result:

```markdown
# Command: create-item.md
---
allowed-tools: ["mcp__plugin_name_server__create_item"]
---

Steps:
1. Gather item details from user
2. Use mcp__plugin_name_server__create_item
3. Confirm creation
```

The skill recommends this pattern for adding validation or preprocessing before MCP calls, which is the step Lena's volunteers were skipping.